**Code session and launcher keys in Claude Desktop on 3P**

`disableDesktopLocalSessions` (Disable local Code sessions), `iosSimulatorEnabled` (Allow the iOS Simulator) and `claudeCodeProcessWrapperEnabled` (Use Claude Code's corporate launcher) are Capabilities keys in the managed configuration of Claude Desktop on 3P (third-party). These three have the Admin Console badge, which means they also work with Admin Console deployments. Two other Capabilities keys lack the badge: `disableWslSessions` (Block WSL sessions) and `codeModeWithSandboxEnabled` (Allow Code Mode where the sandbox is required).